Planning help, a way past a blocker, or a check of the work before it's handed in can all be requested without ending the turn in Claude Managed Agents (beta). The session's primary thread asks a separately configured model and keeps working. To steer the timing, a developer writes it into the system prompt: "You implement backend features end to end. Consult the advisor before major backend design decisions." The model being asked is called the advisor, enabled through the `advisor` setting of the agent's `multiagent` block on supported platforms other than Amazon Bedrock.